A chart in a doc made with Claude can show older numbers than the connected tool it came from. The reason is that Claude captures the data at the moment it builds the chart or diagram, and no live feed keeps it current afterward. Getting up-to-date values takes an explicit request: ask Claude to pull fresh data from the connected tools and update the chart. This snapshot behavior applies to the charts and diagrams embedded in Claude Docs, Claude's living-document feature on paid plans.